**List Project Tag Keys and member tagging**

List Project Tag Keys is the Claude Platform request that reveals whether members can add a tag to chats and sessions. It takes an Enterprise Admin API key with the `read:project_tags` scope. The field to read is `allow_on_chats_and_sessions`, spelled `allowOnChatsAndSessions` in Java and PHP and `AllowOnChatsAndSessions` in C# and Go. When it is `true`, members can add that tag. Such tags enter usage and cost reports through `claude_apps` in the Usage and Cost Analytics API, which is in beta (header `analytics-usage-cost-2026-08-24`).